A home-renovation estimator added two things after its last upgrade: a second opinion for its quoting agent, and a lead agent that farms out plumbing and electrical research. Now the team is going back to the earlier version.

In self-hosted Claude Managed Agents, both agents need edits while 0.20.0 is still running, before the old release is redeployed.

* **Session advisor:** remove it from every agent that has one. The old release can't start sessions for those agents.
* **`multiagent` type:** where it's `multiagent_20261001`, change it to `coordinator`. Left as is, the old release refuses the agent's sessions or drops its subagents, the agents that it hands work to. For an agent with no subagents, remove `multiagent` instead of changing the type.

The lead agent has subagents, so it gets `coordinator`.